Anthropic's time-estimate note is a short addition that the API makes to the system prompt, telling Claude Opus 5.6 and Claude Sonnet 5.6 about how fast they write. It is turned on for the Claude API and for cloud platforms, as stated in the claude.com changelog on December 21, 2026. Anthropic says the note brings the two models' estimates of how long their own work will take closer to the actual time.